**I wrote our coding rules into the main agent's system prompt in the Claude Agent SDK, figuring subagents would pick them up. Is that how it works?**

No. A non-fork subagent, one that starts fresh instead of copying the conversation, goes without three things: the parent's system prompt, the parent's full conversation history, and preloaded skill content unless the skills are listed in `AgentDefinition.skills`. Put rules that the subagent needs into its own `prompt`, and name any skills to preload. This Python example uses a made-up skill name:

```python
from claude_agent_sdk import AgentDefinition

reviewer = AgentDefinition(
    description="Reviews code against team rules.",
    prompt="You review code. Flag functions that lack tests.",
    skills=["team-style"],
)
```

Task details belong in the Agent tool's prompt.